# How to prepare for your first Remote Control session in Claude Code

Remote Control links a Claude Code session on your computer to claude.ai/code or to the Claude app on iOS or Android, so you can leave your desk and keep working from a phone, a tablet or another computer's browser. These steps cover the account and directory checks that come first.

**1. Confirm your plan.** You need a Pro, Max, Ultra, Team or Enterprise subscription, because API keys are not supported. On Team or Enterprise, check that an Owner has enabled the Remote Control toggle at claude.ai/admin-settings/claude-code.

**2. Sign in through claude.ai.** If you have not done so already, start Claude Code:

```bash
claude
```

Then enter `/login` in the session. Skipping this step has a different result for each of two similar commands. With no eligible login, `claude remote-control` stops with an error. `claude --remote-control` opens an interactive session anyway, but Remote Control is off in it.

**3. Run the command in your project directory.**

```bash
claude remote-control
```

**4. Answer the trust prompt.** If you have not trusted this directory before, the command lists what trusting it turns on and then asks `Trust <directory>? [y/N]` before it starts. Entering `y` saves your decision. The home directory is the exception: an answer given there is not saved.

**5. Connect from the other device.** The process keeps running in your terminal and displays a URL for connecting. Pressing the spacebar shows a QR code for your phone.